**Q: When does mcp-usage in Axe Accessibility kick in? My understanding is that it depends on the situation more than on a specific phrase.**

That understanding fits its description. In Deque's Axe Accessibility plugin on the Claude marketplace, mcp-usage should be used whenever two conditions hold. First, the Axe MCP Server tools, analyze and remediate, must be available. Second, the task must involve a topic such as accessibility, a11y (shorthand for accessibility), WCAG conformance, keyboard navigation or modal dialogs. The plugin's other three skills, mcp-audit, mcp-generate-instructions and mcp-setup, are described by example requests, such as "audit accessibility" for mcp-audit or "set up Axe MCP" for mcp-setup.